**My RAG answers tend to be shorter or longer than my reference answers. In Anthropic's RAG cookbook eval, did that kind of mismatch count as wrong?**

No. In the recorded end-to-end evaluation of the Claude Cookbook guide "Retrieval augmented generation" (July 2, 2024), the Claude 3.5 Sonnet judge graded on substance. Answers generated by Claude 3 Haiku passed when they were more concise, phrased differently or more detailed than the reference Correct Answer, provided they contradicted nothing in it and missed no critical information. One answer said "request body" where the reference said "request", and the judge treated that as a minor detail. Another added Python and TypeScript code examples that the reference lacked, and it was also marked correct.